`display: "summarized"` asks the Claude API for a summary of Claude's reasoning in place of the raw thinking. In a streamed request to Claude Opus 5.6 or Claude Sonnet 5.6, this value produces a stretch with no text, after which the summary comes through in `thinking_delta` events, the stream events that carry a thinking block's text. Only the summary is held back. Everything else in the response streams normally, and that includes progress updates.